# Annotated log: the first frame after **Test connection**

A developer at a Claude Enterprise organization points Inference hooks at a new AI security server, has the administrator run **Test connection**, and prints four fields from the request with this Python snippet:

```python
actor, source = frame["actor"], frame["source"]
print(source.get("application"), source.get("client"),
      actor.get("id"), actor.get("groups"))
```

A plausible line of output:

```
config-test None None None
```

**`config-test`.** Connection tests use this `source.application` value, and so do automatic circuit-breaker recovery checks. Ordinary traffic commonly carries `claude-ai`, `claude-code` or `cowork`. Because the field is an open string, an allowlist that refuses everything else would be a bug.

**First `None` (`client`).** A `null` or absent `source.client` says the app isn't known or matches none of the listed kinds. It can occur on connection tests, scripts and scheduled runs, and on requests from any app, mobile included. The server needs a default policy for it.

**Second `None` (`id`).** A connection test has a null `actor.id`, as do many requests from Claude Tag.

**Third `None` (`groups`).** Whenever `actor.id` is null, expect `actor.groups` to be null or left out. The same happens when Anthropic can't look up the groups.

That last value is where code often goes wrong. `groups` has three states: a list of objects, each with a `name`; an empty list, meaning the user is in no groups; and null or absent, meaning unknown. Writing `actor.get("groups") or []` merges the third state into the second. Test `is None` separately and send that case to a default policy.